To read or change a user's policy in Zoom Phone, an integration picks between an `:admin` and a `:master` granular OAuth scope, since no suffix-free option is listed. The first two scopes below are for getting user policy details and the last two are for updating user policy:

```
phone:read:user_policy:admin
phone:read:user_policy:master
phone:update:user_policy:admin
phone:update:user_policy:master
```

These `user_policy` entries sit in the Users table of the Zoom plugin's granular scopes reference, in Anthropic's knowledge-work-plugins repository.